**How a Claude Code agent responds around Slack guests and shared channels**

Slack channels with guest users, and Slack Connect channels shared with other organizations, fall under a response policy on the Claude Code agent. The agent can be set to "allow", to "restrict", or to "channel", where it answers from that channel's own content and configuration only. "allow" is capped in Slack Connect channels, where it yields no more than "channel" access. If the agent's own policy is removed, it inherits the surrounding default and the reported value is "default". The Compliance API reports the new value as `guest_policy` on a `ccr_agent_updated` activity, only for updates that changed it.